The usage notes of the initiating-coverage report template, in Anthropic's financial-services repository, call page 1 the most important page of an equity research initiation report. Its executive summary must contain all key information: fast facts, a financial snapshot, three charts, a valuation summary, the thesis and the risks. Although it appears first, the notes say to write it last, after the full analysis is complete.